The fallback branch `case _:` in a Python `match` on a Claude Messages API `stop_reason` catches every value that has no case of its own. When it returns the response text, it accepts all of those values as complete, not only `end_turn`. One such value is `schema_enforcement_failed`, which models later than Claude 5.5 can return when output does not match the schema. Applications using structured outputs or strict tools should add a case that discards the response without running its tool calls. In this excerpt, `discard_response` is application code:

```python
match response.stop_reason:
    case "schema_enforcement_failed":
        return discard_response(response)
    case _:
        return next(
            (block.text for block in response.content if block.type == "text"),
            "",
        )
```